An advisor who wants to read the onboarding example thread in CAIS, together with its sources, needs a way to reach it. Anthropic's Claude for Financial Advisors plugin provides for this by instructing Claude, once it has listed the citations under the answer from CAISey, CAIS's assistant, to give the full, unshortened address of the thread's session link.